**So the losing output in a skill-creator comparison still gets its own pros, cons and pass count recorded? I'd like to see what B did well even when A wins.**

Yes, both outputs are covered. In `comparison.json`, written by the blind comparator of Anthropic's skill-creator skill, `output_quality` gives A and B each a `score` plus lists of `strengths` and `weaknesses`. `expectation_results` gives each of them `passed`, `total`, `pass_rate` and `details`, whose entries have `text` and `passed`. In the `schemas.md` example A is the winner, and B's parts read:

```json
"output_quality": {
  "B": {
    "score": 5,
    "strengths": ["Readable output", "Correct basic structure"],
    "weaknesses": ["Missing date field", "Formatting inconsistencies", "Partial data extraction"]
  }
},
"expectation_results": {
  "B": {
    "passed": 3,
    "total": 5,
    "pass_rate": 0.60,
    "details": [
      {"text": "Output includes name", "passed": true}
    ]
  }
}
```